**Our runbook says "`program_error` = workflow too big, split the job." Is that mapping correct?**

No, limits have their own error types. For a workflow run in Claude Managed Agents (beta), the `error` result breaks down this way:

- `timeout_error`: the run reached its lifetime limit.
- `thread_limit_error`: the run went over its limit on the agents that a workflow starts.
- `unknown_error`: the run went over one of the server's other workflow limits, or the server couldn't continue the run.
- `program_error`: the workflow's code failed, or it broke a workflow rule that isn't a limit. A failed or uncreatable thread that the workflow let end the run also lands here.

Point the "too many agents" advice at `thread_limit_error`, and note that `unknown_error` doesn't always mean a limit.